Recruiters at a staffing agency say that the job postings read stiffly since the writing tool moved to Claude Fable 5. The tool loads a skill, a set of reusable instructions written for an earlier model, that fixes sentence counts, bullet order and a closing phrase for every role.

The skill is the first suspect. Skills developed for prior models are often too prescriptive for Claude Fable 5 and can degrade its output quality, so refactoring existing prompts and skills is a recommended scaffolding change.

The developer reviews the skill and the system prompt rule by rule, and produces postings both with and without the older instructions. Where Claude Fable 5's default performance is better without a rule, that rule is a candidate for removal. Instructions that still improve the postings, perhaps the agency's required salary line, can stay.